Anthropic service accounts (`svac_...`) are principals for software. Each is a named, non-human identity defined at the organization level, without an email, a password, or a Claude Console login. Two kinds of credential act as a service account: service account keys and the federated tokens minted by Workload Identity Federation. This differs from a workspace API key, which is itself the credential. A service account instead has credentials, making it easier to audit which workloads acted as which service account.